**Q: My impression is that the Automox plugin for Claude is a small wrapper with a dozen or so tools. Is that about right?**

No, it is much larger than that. The official Automox MCP server, listed in the Claude marketplace as a Claude Desktop Extension, exposes 133 MCP tools spread across 18 domains, such as devices, policies and patches. Tools are only one of three things it provides. It also offers 14 MCP resources, some of which are interactive MCP App UIs, and 6 workflow prompts, including `patch_tuesday` and `triage_failure`. The full count in the listing is therefore 133 tools, 14 resources and 6 prompts.